**ZDR just hides a session from the list, right? If I already know the session, I can still fetch its messages directly from the Claude Compliance API?**

No. When zero data retention (ZDR) is in effect for a local session, meaning one that runs on a user's machine, the session is unavailable by both routes. It is excluded from the list results of the local session endpoints (`/v1/compliance/apps/sessions/local`), and the retrieve and messages endpoints return 404 for it.

So requesting the session directly gives the same outcome as listing: nothing comes back. If your exporter for a Claude Enterprise organization hits a 404 on a local session, ZDR is one explanation to check before assuming the request was built wrongly.